On a company-managed Windows laptop, a QA engineer named Noor tries to reopen yesterday's Claude Code conversation. Under `Failed to resume session <session-id>` she sees a longer message that begins:

```text
Windows reported an error (EBADF) when Claude Code read this session's transcript file
```

Claude Code v2.1.282 and later show this when the session's saved transcript file opens normally but reading it fails with the system error EBADF. That error gives no reason, so Claude Code suggests a likely one: other software intercepting file reads, such as security, encryption or endpoint-management tools.

What happens next depends on how Noor resumed. A `claude --resume` or `claude -p` command exits with code 1 after the message. If she used `/resume` from inside a session, that current session keeps running.